**Q: Not on AWS. Options for Claude Managed Agents?**

A: Besides its two AWS options (Claude Managed Agents for Amazon Bedrock and Claude Managed Agents on Claude Platform on AWS), Anthropic names two more. Claude Managed Agents, its suite of composable APIs for building and deploying agents at scale, is available on the native Claude Platform, where Anthropic runs the infrastructure. Customers can also run agents in their own environment with self-hosted Claude Managed Agents. The self-hosted option was in private beta when Anthropic announced the public preview of the Amazon Bedrock version.